The media limit on the Claude API is the number of images or PDF pages that one request may contain. On March 13, 2026, Anthropic raised it from 100 to 600 for requests that use the 1M token context window. The figure of 600 is counted for each request, and the increase is tied to using the 1M window.